**When should my loop fire a compaction that keeps recent turns? Is watching input tokens enough?**

Count the output as well. Anthropic's Python loop for keep-tail compaction (Claude API beta, header `compact-2026-09-04`; older turns are summarized, recent ones kept verbatim) adds both numbers, since the next request resends the reply you just received:

```python
conversation_tokens = response.usage.input_tokens + response.usage.output_tokens
if conversation_tokens > COMPACT_AT_TOKENS and KEEP_TURNS < turn < len(QUESTIONS):
    ...  # split the history and compact the older part
```

Set `COMPACT_AT_TOKENS` close to your real input budget. The example's value of 2000 is deliberately low so that a short conversation compacts.

The second condition matters too. `turn` is the current turn number, `KEEP_TURNS` is how many turns are retained, and `QUESTIONS` is the example's list of user messages. Requiring `KEEP_TURNS < turn` guarantees the older part is never empty.